# Questions about backing up a Claude Desktop configuration to a file

*How do I save a copy without risking the one I have?*

Request the Admin API's `desktop_config` endpoint with a key that has the `read:desktop_config` scope, and download to a temporary name:

```bash
curl -sS --fail-with-body https://api.anthropic.com/v1/organizations/desktop_config \
  -H "x-api-key: $ANTHROPIC_ADMIN_KEY" \
  -H "anthropic-version: 2023-06-01" \
  -o desktop-config.json.tmp \
  && mv desktop-config.json.tmp desktop-config.json
```

If the request fails, `mv` never runs. The previous file survives and `desktop-config.json.tmp` holds the error message.

*What does the file contain?*

Six fields: `config` (the organization-wide settings, in the nested v2 bootstrap format), `status`, `group_settings`, `version`, `checksum`, and `updated_at`, the time of the most recent change.

*Are my header values in it?*

No. Saved header values are never returned. Every stored value in a `headers` or `customHeaders` map reads `[stored on server - enter a new value to replace]`.

*Can I write the file's placeholders back?*

Yes, in the usual case, where the placeholder tells the server to keep what it has stored. The write fails with `400` unless you supply the real value when nothing is stored under that header name (a first write, a renamed header, or a renamed server) or when the write redirects the headers, for example through a new `baseUrl`.

*My copy says `status` is `disabled`. What does that mean?*

The configuration isn't being served to users' apps, as if none were saved. Writing that value back from an old copy has the same effect. Running apps carry on, but the next launch brings a **Restart required** prompt, and **Restart** returns the device to standard Claude Desktop, signed out. New sign-ins also stay in standard Claude Desktop.